**Turning on session state notifications**

An application on the Claude Agent SDK for TypeScript that expects events about session state changes and sees none may be missing an opt-in. Release 0.2.83 stopped delivering these events unless the following variable was set to `1`:

```
CLAUDE_CODE_EMIT_SESSION_STATE_EVENTS=1
```

The events that this setting switches on are named `session_state_changed`.